**Using Claude Code with a Google sign-in and a Google Cloud bill**

A developer whose team pays for Claude through Google Cloud Marketplace can run Claude Code (2.1.307 or later) on that same bill. Logging in to an Anthropic account is unnecessary, and an existing Anthropic login can be left alone. What matters is the Google side: Application Default Credentials, set up with `gcloud auth application-default login`, have to belong to the account holding `roles/claude.user` on the project. The service that makes this possible is Claude Models on Google Cloud (Anthropic managed).